A content editor at an insurance broker knows three awkward things about his company's files. Two tone documents disagree with each other. Some teams still open a pre-rebrand guide. A junior writer once produced a very detailed word list that nobody senior approved. He wonders how an automated brand search treats such cases.

Triage in the discover-brand skill, part of Tribe AI's Brand Voice plugin for Claude Cowork, flags exactly these three kinds of material for review. The first is sources with conflicting information. The second is STALE sources, outdated content superseded by newer versions, that teams may still be referencing. The third is sources with high specificity but low authority: detailed, actionable guidance written by someone such as an individual contributor or unknown author. Each of the editor's three problem files matches one of these review criteria.